A contractor's engagement with a sailing-club membership app has ended, and the admin wants to cut off his Claude Code use. Her first idea is to retire the whole area where Claude Code activity appears.

That would hit everyone. The area is the Claude Code workspace on Claude Platform, and archiving it disables Claude Code sign-in through Console billing for the whole organization.

Removing the one person is enough. Claude Code mints a per-user API key in this workspace when a member signs in, and that key is tied to its owner. It stops working once the owner is removed from the workspace or from the organization. A workspace key behaves differently and doesn't stop working that way, so any workspace keys the contractor created need separate attention. The admin removes the contractor and leaves the Claude Code workspace unarchived.